Mutiny, a startup that generates branded sales assets, refined its system prompt together with Anthropic's team while evaluating Claude Opus for creative work. The effort drew on techniques from Anthropic's frontend design research, with the aim of steering Claude past its default design patterns toward more varied, distinctive output. The tipping point came during a weekend of testing. "It was the highest benchmark we had achieved on our internal design eval," said CTO Nikhil Mathew, who noted high-quality outputs and a much wider range of them.